Naming conventions for Agent Skills should be consistent across an entire organization. The recommendation applies at the organizational level, so sales, engineering and finance teams all follow the same pattern when they name their Skills. Consistent naming is paired with cataloging, in which the enterprise keeps an internal registry recording each Skill's purpose, owner, version, dependencies and evaluation status.